**Q: Someone mentioned a cruise-line test that sold JAKALA on Claude. What's the story there?**

JAKALA, a data and AI company in Milan, set several frontier models an identical assignment: carry out a full week's media-performance analysis for a luxury cruise client from end to end, including tool calls into JAKALA's geo-intelligence engine. Anthropic's case study reports that Claude's output was the only one to clear JAKALA's senior strategy directors without revisions. The Claude version used in the test is not named.

Amedeo Guffanti, Global Managing Director of JAKALA's Activation Business Line, recalled: "That was the signal. We were no longer talking about a generative tool. We were talking about a colleague."